To help hospital-cafeteria managers brief their staff, a developer sketches a keyword detector: spot words like "deck" or "slides" in the message, then tell Claude which procedure to follow.

The PowerPoint Agent Skill makes the detector unnecessary. This pre-built Skill, `pptx`, creates and edits presentations. List `{"type": "anthropic", "skill_id": "pptx", "version": "latest"}` in `container.skills` of a Messages API request, and enable the required code execution tool in `tools`.

Given a message such as "Create a presentation about the new lunch menu with 5 slides", `claude-opus-5-6` automatically matches the task to the PowerPoint Skill, loads the Skill's full instructions, and runs the Skill's code to build the presentation.

The loading step is the second level of progressive disclosure. At the first level, Claude has only each Skill's metadata, its name and description, which it loads at startup to discover what is available.